**How to put Serena's code tools to work in Claude**

Serena is an MCP (Model Context Protocol) server, available as a Claude plugin, that gives Claude semantic tools for retrieving and editing code. These tools operate on symbols, the named elements of a program such as classes, functions and methods. According to Serena's marketplace listing, this turns Claude into a coding agent with capabilities like those of an IDE (integrated development environment), able to navigate a large codebase without reading entire files.

1. **Install the plugin.** After installation, Claude gains Serena's semantic code tools automatically.

2. **Ask where something is defined.** Requests are written in ordinary language. One example prompt from the listing reads: "Show me where the authenticate function is defined".

3. **Ask where something is used.** To locate references across the codebase, name the symbol of interest: "Find all references to the UserService class".

4. **Request a targeted edit.** Describe the change and its position relative to a symbol: "Insert a logging statement after the validateInput method".

Behind these requests is a set of named tools. For symbol-level code extraction, Serena includes `find_symbol` and `find_referencing_symbols`. For changing code, it offers precision editing operations, of which `insert_after_symbol` is the example that the listing names. None of the three sample prompts mentions a tool by name; each states the task and the symbol it concerns.